**Q: I'd like to tidy up the `id` on my Claude Desktop command-based SSH connection. It's just a label, so changing it is harmless, right?**

It's more than a label. In `sshHostCommands`, Claude Desktop stores the connection's host under the `id`. Give the entry a different `id` and the connection begins again without a host. The machines it already had keep running, and Desktop can still connect to them. The text shown in the environment selector comes from `name`, not `id`.

When you do pick an `id`, it can have at most 64 characters drawn from ASCII letters, digits, `.`, `_`, and `-`, and the first character must be a letter or digit. Choose a value that no other entry uses, either in `sshHostCommands` or in `sshConfigs`, the setting for connections that specify an `sshHost`.